A team on a cloud platform that changes its model from Claude Sonnet 5.6 to Claude Fable 5.2 has one check to make before sending traffic. Claude Fable 5.2, like Claude Opus 5.6, requires 30-day data retention, which isn't required by Claude Sonnet 5.6, Claude Haiku 5.5, Claude Opus 5.5, Claude Sonnet 5.5 or Claude Haiku 4.5. Some organizations qualify for zero data retention (ZDR) on those two models. An unmet condition results in a 400 error from the Claude API. The rules to review, also for ZDR customers, are the model-specific data retention requirements.